# Troubleshooting List Compliance Roles (Claude Compliance API)

These entries cover calls to `GET /v1/compliance/organizations/{org_uuid}/roles`, the Claude Compliance API endpoint that lists an organization's roles.

## The response stops at 500 roles

A request that leaves out the `limit` query parameter gets the default maximum of 500 results. Raise `limit` for larger responses, up to its ceiling of 1000. The smallest allowed value is 1, so keep any configured value between 1 and 1000. If the response has `has_more` set to true, further records remain and need another request.

## The roles are not the ones you expected

Look at the value placed in the path. The endpoint has exactly one path parameter, `org_uuid`, and it decides which organization's roles come back. It is a string and has to be the organization's UUID, so confirm that your script substitutes the UUID of the organization you intend.

## Date parsing fails on some roles

A role carries two timestamps: `created_at` for its creation and `updated_at` for its most recent update. Each is typed as string or null, so test for null before parsing. A value that is present follows the RFC 3339 date-time format, as in `2025-03-12T18:22:41.123456Z`, so the parser should accept fractional seconds like those shown.

## You are unsure which headers to send

Two request headers are defined for the endpoint. `anthropic-version` is a string and is not marked optional, so include it. `x-api-key` is an optional string.